**Choosing headers for a shared request helper**

A platform engineer named Wen is writing a small HTTP wrapper that her colleagues will use to retire agent sessions hosted on Amazon Bedrock. She wants to know which Anthropic-specific headers the wrapper should expose and what to use as starting values.

The Archive Session endpoint for Managed Agents on Amazon Bedrock (`POST /anthropic/v1/sessions/{session_id}/archive`, beta) accepts two such headers, and both are optional. `anthropic-version` is a string. `anthropic-beta` is an array of `AnthropicBeta` values. Anthropic's example request for the endpoint sets them like this in curl:

```bash
-H 'anthropic-version: 2026-10-21' \
-H 'anthropic-beta: managed-agents-2026-04-01'
```

Wen therefore gives her wrapper a string setting for the version and a list setting for the beta values, and she seeds them with `2026-10-21` and `managed-agents-2026-04-01` to match that example.